**Q: New to this API. Can I see what a single claude.ai Project cost us, maybe by typing part of its name?**

You can isolate a Project, but by its ID rather than its name. On the Claude API's beta endpoint `GET /v1/organizations/analytics/cost`, the `claude_project_ids[]` filter selects usage in specific claude.ai Projects by Project ID, which looks like `claude_proj_...` or `chan_...`. The match is exact, so supply the full ID. Usage outside a Project never matches this filter.

For separate values per Project, add `group_by[]=claude_project_id`. That grouping can lower the maximum date range below 31 days and can make `ending_at` required.